**The `user` tier as the default in Claude Code mod tests**

`user` is the tier, or place in the order mods run in, that a Claude Code mod gets when its TypeScript test file never calls `tier`. A test of a policy mod, which is a mod an organization lists in `prependPlugins` to refuse other mods before they load, doesn't rely on that default. It calls `tier('prepend')` from `claude-code/testing` so that the policy mod loads ahead of every other mod.

```typescript
import { expect, test, tier } from 'claude-code/testing'

// Without this line the mod would load as user
tier('prepend')
```